To keep a multi-hour database migration agent running, a developer added logic that retries a turn on another model. The agent normally uses Claude Fable 5.2, and he wants to know what a retried turn can still see of its reasoning.

In most cases the retried turn sees none of it. When a conversation leaves Claude Fable 5.2 or Claude Mythos 5.2, the Claude API drops their reasoning, held in thinking blocks, for turns that run on any other model. The single exception is Claude Opus 5.6, which keeps it. A switch between Claude Fable 5.2 and Claude Mythos 5.2 also keeps it.

Retries get no special treatment: those on Claude Fable 5.2's permitted fallback targets count among the turns that lose the reasoning. The request still succeeds, so the developer shouldn't expect an error to signal the loss.